**`writer.encrypt` in pypdf**

`writer.encrypt("userpassword", "ownerpassword")` is the pypdf call that the `pdf` skill of the research-agent demo in anthropics/claude-agent-sdk-demos uses for password protection. The user password is the first argument and the owner password is the second. The skill makes the call on a `PdfWriter` after all pages have been copied over from a `PdfReader`, and before the output file is written.

```python
from pypdf import PdfReader, PdfWriter

reader = PdfReader("input.pdf")
writer = PdfWriter()

for page in reader.pages:
    writer.add_page(page)

# Add password
writer.encrypt("userpassword", "ownerpassword")

with open("encrypted.pdf", "wb") as output:
    writer.write(output)
```